**Q: Context7 plugin: which tools does it expose?**

There are two main ones in the Context7 plugin, the Claude marketplace plugin for Upstash's documentation lookup MCP server:

- `resolve-library-id` takes the name of a library and matches it to a Context7-compatible identifier.
- `query-docs` retrieves the documentation for a specific library.

The two cover different jobs. One is about working out how Context7 identifies the library you mean, and the other is about fetching that library's documentation. Context7 draws this material, which includes version-specific documentation and code examples, directly from source repositories and delivers it into the LLM's context.